**Why a team's requests may skip its own upstream**

If a team's traffic goes to a shared upstream rather than the one set aside for it, check the order in the Claude apps gateway's `gateway.yaml`. An upstream open to everyone that appears above the team's entry receives the team's requests first. Moving it to the bottom of the list fixes the order. The open upstream is the one lacking a `groups` list, the key (Claude Code v2.1.314 or newer on all replicas) that limits an upstream to named identity provider groups.